In the Claude for Manufacturing plugin, `customer-inquiry-intake` has its intake form printed after the summary, not in place of it. The form appears as a field table with columns for field, value, source and reading basis, and not as a YAML block. Real field names are shown, such as `geometry_path: C2` (C2 is the drawing path), and each tolerance carries its `reading_basis` and `source_ref`. The skill explains that `quote-build` and the estimator check the fields, and "a field nobody printed is a field nobody checked".